# Decision guide: enable, pilot, or postpone the unified Claude experience

The unified Claude experience is generally available for Claude Enterprise organizations. It combines Chat and Cowork on web, desktop, and mobile, so members start working without first picking one of them. Admins control it through the setting Chat and Cowork unified. Three questions settle the path.

**Is your organization eligible?** Not yet, if it uses any of these:

- zero data retention for Claude Code
- the HIPAA-ready configuration
- customer-managed encryption keys

Such organizations remain on their current configuration.

**Are you content with the default date?** Inaction is itself a decision. Your general availability email names a date, and the unified experience turns on that day unless an admin acts. An eligible organization that needs more time can opt out for now by selecting Keep disabled in Organization settings > Capabilities. One that is ready can turn it on today for the whole organization.

**Do you want evidence before a wide release?** Follow the recommended three-step rollout:

1. *Review.* Bring in IT, security, and procurement. Two components are in scope: Claude chat and Cowork in the cloud.
2. *Pilot.* Use a sandbox organization or a single role. Before starting, check your egress, connector, sharing, and Computer access settings.
3. *Expand.* Monitor usage and feedback for two to four weeks, then add members in waves.

When the review will not finish before the date in the email, selecting Keep disabled prevents the default change from arriving ahead of the pilot.